**Q: How does the debugging guide in Anthropic's re:Invent 2025 agent demo go about finding the actual cause of a bug?**

Root cause analysis is Step 2 of the Debugging Guide in `anthropics/riv2025-long-horizon-coding-agent-demo`, an archived demo repository, and it has three parts.

First, the agent reproduces the issue consistently, works out the exact steps, and documents the reproduction in `claude-progress.txt`. Second, it isolates the problem domain: whether the issue is frontend, backend or integration, which specific component or file is involved, and what the last working state was according to `git log --oneline`. Third, it traces the data flow with logs at input, processing and output:

```javascript
// Strategic console.log placement
console.log('[Component/Function] Input:', { param1, param2 });
console.log('[Component/Function] Processing:', intermediateResult);
console.log('[Component/Function] Output:', finalResult);
```